A single sentinel value like NULL, None or -1 can signal either a failed allocation or a structural error, and a port has to handle the two with different constructs. After a failed allocation the operation aborts, whereas after a structural error the code records it and hands back the same partial result the original returned. To keep them apart, each guard row in the inventory (see `templates/inventory.tsv`) is labeled `allocation-guard` or `precondition-guard`. The Claude Code Migration Kit's RULEBOOK.md template names this the error-recovery rule.